**Handling duplicate tool names across MCP servers**

A proxy or client that merges tools from several Model Context Protocol servers can end up with two tools both called `search`. Neither server is at fault, since MCP 2026-07-28 scopes tool name uniqueness to a single server. The aggregator SHOULD resolve the clash itself, and one suggested way is to put a server identifier in front of each tool name. One value is a poor choice for telling servers apart: different servers may report the same `name` in `serverInfo`, so disambiguation SHOULD NOT depend on it.